A developer starting a new agent that fills in shift rosters in a fire station's desktop software has a checklist copied from an older project: find the beta flag, name the tool, measure the screen's width and height. She wonders which values the current version expects.

None of those three items applies to the computer toolset, the current request shape for computer use on the Claude API. It is generally available (GA), so the request carries no beta header for it. The declaration is one entry in `tools`, with no `name` and no display dimensions:

```json
"tools": [{"type": "computer_toolset_20260801"}]
```

Her checklist describes the earlier `computer_20251124` tool, which uses the beta `computer-use-2025-11-24`, `name: "computer"`, `display_width_px` and `display_height_px`. Toolset availability depends on the model and platform, so she confirms that hers offer it, and she runs the roster software in a sandbox.